# Catching up on a long email thread with checkable sources

Finding out who owes what on a lengthy thread does not require reading each message. Claude goes through the entire conversation, covering all forwards and replies, then lays out the decisions, the open items, and the obligations. The result can be checked, because every statement cites its original email and one selection brings that email up in Outlook. "Who owes what on this thread?" is a typical request. The feature is long-thread summarization in Claude for Outlook, an add-in for Pro, Max, Team, Enterprise, and third-party platform users, not those on Free.